The metering that enforces each user's spend limits in Claude for Government has a second job: it supplies the usage figures that organization owners read on the Analytics page. An owner who wonders which clock those figures follow should look at the browser, because times on the Overview tab of Analytics appear in the browser's own time zone.